**I'm new to Cerebrium and have some Python code I want to get running there. What can the skill in the Cerebrium Skills plugin actually be used for?**

The Cerebrium Skills plugin, listed in the Claude marketplace, includes a skill named `cerebrium`, and its description says to use it for any Cerebrium task. Deploying Python code to serverless GPU or CPU is the first example given, so your case fits directly. The description also names writing or fixing the `cerebrium.toml` file, along with choosing hardware and regions. For code that is already deployed, the skill covers calling deployed endpoints, including REST, streaming and WebSocket ones.